`messages.stream()` is the Anthropic SDK streaming method that lets a stream's OpenTelemetry span carry Claude's response. This matters in content mode, the tracing setting (`content_mode` set to `content`) that puts prompts and responses into spans. A stream read any other way produces a span without the model response. The equivalent calls in other SDK languages are:

| Language | Call |
| --- | --- |
| Go | `Messages.NewStreaming()` |
| Java | `messages().createStreaming()` |
| C# | `Messages.CreateStreaming()` |
| PHP | `messages->createStream()` |
| Rust | `create_stream(params).accumulate()` |